**OAuth app for a test server**

A separate OAuth app in the Claude Console backs the test server in sign-up with Claude from a connector (beta); the test server is a copy of the connector and its authorization server that the listing doesn't use. The app matches the main app's client type and setup, but it registers the test server's redirect URI, and the test server receives its client ID. Publishing this app isn't necessary.